**Q: Getting `'BinaryAPIResponse' object has no attribute 'content'` when saving a file that a Skill generated. Fix?**

Replace `.content` with `.read()`. As the CLAUDE.md of the Skills cookbook in anthropics/claude-cookbooks notes, `client.files.download(file_id)` returns a `BinaryAPIResponse`, and that object has no `.content` attribute. Accessing it raises the error you are seeing. The file's bytes come from calling `.read()` on the downloaded object, and the result can be written to a file opened in `'wb'` mode:

```python
file_content = client.files.download(file_id)
with open(path, 'wb') as f:
    f.write(file_content.read())
```